An analyst at a utility company must learn how billing corrections are really handled before an agent is built for them. The manual is years old, and the three people who know the work have little time to spare.

Anthropic's forward deployed engineering (FDE) team describes this as the reality in most enterprises: knowledge of how work is done is not written down, or is often out of date, and it sits with time-constrained people. Discovery therefore needs to use their time well. The team's December 7, 2026 article, "How Anthropic's engineers turn ideas into AI agents," says discovery moves fastest with:

- well-defined standard operating procedures (SOPs);
- clearly articulated edge cases;
- one business DRI, the person who settles conflicting information;
- subject matter experts (SMEs) with dedicated review time; and
- recordings of discovery sessions for Claude to analyze.